**Q: Okay, this has bugged me forever. There was a time when most LLMs couldn't count the r's in "strawberry." How could something that writes whole essays fail at that?**

The explanation is tokenization, the step that splits text into chunks before a model processes it. You see "strawberry" as a row of letters, so counting the r's means looking at each one. A language model doesn't receive letters one by one. It receives a list of numbers, one ID per chunk of text, drawn from a vocabulary it learned. Each chunk with its ID is called a token. The individual letters aren't delivered as separate items, which is why most LLMs once stumbled on the question. Tokens also have a practical side: they are the unit in which Claude usage is measured.